**Making sense of this month's pay**

Kenji, a field technician, sees a different amount in his account than he expected and wants to see how his pay was put together and when the next payday falls. His employer uses Remote, which operates global employment, including payroll.

Remote MCP, Remote's connector for AI tools, has four payroll tools in its Claude marketplace listing on claude.com:

```
get_payroll_calendar
list_employee_payslip_files
get_payslip_breakdown
list_employee_payroll_outputs
```

By name, `get_payslip_breakdown` fits his question about how the amount was composed, and `get_payroll_calendar` fits his question about dates. `list_employee_payslip_files` and `list_employee_payroll_outputs` round out the set, pointing to payslip files and payroll outputs. Remote's listing says the connector lets people query workforce data in natural language, so Kenji's questions can be put in plain words. The listing offers an "Add to Claude" option.